**A password helper that never gets called**

Nadia, a DevOps contractor, has a small script that prints a git token when git asks for a password. She registered it in the image's git config under `core.askPass`, but the clone at the start of each Claude session never uses it.

The cause is the Claude Code self-hosted runner, the process that runs cloud sessions on your infrastructure (public beta on Team and Enterprise plans). For its built-in clone and fetch, the runner clears `core.askPass`. An askpass helper has to be set through the `GIT_ASKPASS` environment variable instead:

```
GIT_ASKPASS=/opt/runner/git-askpass.sh
```

The path here is an example. Nadia should keep the script somewhere sessions can't write to, because the runner's own git runs it when cloning or fetching.